Rafael edited his github.com repository's configuration so that Claude would handle automated update pull requests, adding a long list of bots and an extra option he guessed at. Claude now says it can't make sense of the settings.

The comment is `PR Steward can't read this repository's settings for bots`, from PR Steward, the Claude Code feature that watches pull requests. Rafael should fix the `steward:` block in `.claude/skills/steward/SKILL.md` as the comment says, and also check these rules:

- Each bot is written in the form `bot:renovate`.
- The `bot_authors` list has at most 20 bots and omits `bot:claude`.
- The block has no key other than `bot_authors`, `max_usd_per_pr`, and `allow_auto_merge`.

The comment about the block may appear on another pull request from a bot, so he may need to look there.